The Models API is the programmatic route to the limits and capabilities of Claude Sonnet 5.5, whose model ID on the Claude API is `claude-sonnet-5-5`. A developer's code queries it to obtain that information directly, so the values do not have to be looked up by a person and copied into the program by hand.